# Troubleshooting Claude's built-in web search tool (Claude API)

The web search tool lets Claude look up current or specialized information on the internet in order to answer questions. The entries below cover common points of confusion.

**Claude does not search the web.** Check two prerequisites. First, your organization must enable the Web Search tool in the settings console before anyone uses it; look under https://platform.claude.com/settings/capabilities. Second, the tool's schema has to be included in the `tools` array of the API call. A Python schema looks like this:

```python
web_search_schema = {
    "type": "web_search_20250305",
    "name": "web_search",
    "max_uses": 5
}
```

If both are in place, keep in mind that including the schema makes search available, and Claude decides automatically when a web search would help with the user's question.

**One question led to several searches.** Claude may decide that additional searches are needed after it sees the first results. The `max_uses` field sets the limit on how many searches it can perform, which keeps API calls from becoming excessive. Lower the number to allow fewer searches.

**There are more results than the `max_uses` value.** The limit applies to searches, and a single search returns multiple results.

**The titles and URLs are hard to find in the response.** Look for the `WebSearchToolResultBlock`, which contains the search results. Every individual result is a `WebSearchResultBlock`, and that is the block with the title and URL.